Developers looking for canonical, official examples of Claude Managed Agents can read them as rendered notebooks on platform.claude.com/cookbook. The launch-your-agent skill's example bank, dated 2026-06-14, describes them as Python notebooks that come with example data, helper code in `utilities.py` (one helper being `stream_until_end_turn`), and five integration subfolders named slack/, sentry/, linear/, cma-mcp/ and self_hosted_sandboxes/. On GitHub, the place to find them is the `managed_agents/` folder of anthropics/claude-cookbooks.